Getting Claude oriented after its context is cleared involves three things a developer can spell out. Scope comes from "Call pwd; you can only read and write files in this directory." History comes from "Review progress.txt, tests.json, and the git logs," which points to the progress notes, test record and commit log. A baseline check comes from "Manually run through a fundamental integration test before moving on to implementing new features." For current models, including Claude 4.6 and later models and Claude Haiku 4.5, this practice is being prescriptive about how a fresh context window starts.